A Zoom App's backend can obtain user identity and meeting context from an HTTP header, provided it holds the app's client secret. The header is encrypted, and in Node.js the decryption key is derived from that secret:

```javascript
const key = crypto.createHash('sha256')
  .update(clientSecret)
  .digest();
```

Zoom sends this header, `X-Zoom-App-Context`, when loading the frontend. The Zoom Apps architecture guide in the Zoom plugin (anthropics/knowledge-work-plugins) names the route the header layer, one of its three data access layers.